**I'm building search over a codebase and have used generalist embedders before. What would I gain or give up with `voyage-code-2`?**

The Claude Cookbooks embeddings guide describes Voyage AI's `voyage-code-2` as optimized for code retrieval and claims that it is "17% better than alternatives". The guide adds that the model is also state of the art on general-purpose corpora. Compared with the generalist `voyage-2`, it offers 4x the context length, 16000 against 4000, which the guide says allows more flexible usage. The trade-off the guide names is a slightly higher latency. Its vectors are also larger, with an embedding dimension of 1536 where `voyage-2` has 1024.